**Which status blocks on the external storage data source tell me about the bucket check?**

In the Anthropic Terraform provider, the `anthropic_beta_external_storage` data source describes a storage bucket in your organization's own cloud account. Three of its nested status schemas carry check information: `status.active`, `status.available` and `status.draining`. Each of the three has the same pair of read-only attributes, `healthy` (a Boolean) and `last_checked_at` (a String). The first reports whether the bucket passed its latest recorded check, and the second reports when that check ran. `healthy` can stay `true` after the bucket stops working, so don't use it for monitoring. The provider is in public beta, and breaking changes may require updates to your configuration.